**When an agent guesses or produces thin work**

Thin work, guesses, and mistakes are what to expect from an AI agent that lacks access. A human-agent team, in which people and agents work together, prepares for this by making sure that agents are equipped for their jobs just as the people are. The Claude Academy course "Building Effective Human-Agent Teams" includes this among its readiness checks for multiplayer AI, under the name "the right tools for every teammate."